# Troubleshooting: a Claude Code worktree that git refuses to remove

**Symptom.** You run `git worktree remove` on a worktree that Claude Code created, and git refuses because the worktree is locked. A git worktree is a separate working directory with its own files and branch, and a locked one is protected from removal.

**Where the lock came from.** Claude Code takes a `git worktree lock` in two situations:

- On the worktree it creates for an agent. The lock stops concurrent cleanup from deleting the directory during the agent's first run, before any resume.
- On the worktree it created for a session you sent to the background. That lock holds while the session runs, which is why `git worktree remove` is rejected and why the periodic sweep, Claude Code's automatic cleanup of old subagent and background-session worktrees, skips it.

**If the session was killed.** A background session that dies doesn't strand its worktree in a locked state forever. The sweep releases locks that Claude Code set for sessions whose process has exited.

**If you locked it yourself.** The sweep never releases a lock that you placed with `git worktree lock`, so removing that lock is your job.

**Fix.** For a worktree that the sweep keeps, unlock it if git reports a lock, then remove it:

```bash
git worktree unlock .claude/worktrees/feature-auth
git worktree remove .claude/worktrees/feature-auth
```

Add `--force` to `git worktree remove` when the worktree has uncommitted changes or untracked files.

**Before reusing the name.** If you remove a worktree this way and later pass the same name to `--worktree`, Claude Code overwrites the `worktree-<name>` branch without checking for unmerged commits. Push or merge those commits first.